Some teams leave old software alone until it fails, until its programmers retire or until a regulatory deadline looms. They then rush to work out what undocumented code does and to patch systems that are 30 years old. Anthropic's code modernization playbook has a name for this reactive pattern. Its example maturity model, which ranks modernization practice in four levels, calls it the Ad hoc level and places it at the bottom.